A teammate says the services were enabled last week, and you want proof before deploying an application that calls Claude Models on Google Cloud (Anthropic managed). Seeing only one of the required names isn't enough, since every calling project needs `claude.googleapis.com` as well as `anthropic-managed-claude.cloudpartnerservices.goog`. Look for both in the list of enabled services that this gcloud command prints, using your project ID in place of the placeholder:

```bash
gcloud services list --enabled --project=my-project-id
```